**AI Fluency for Scientists: how long is each lesson? Mostly reading?**

*I only have short gaps between experiments.*

Short gaps are enough. A lesson in AI Fluency for Scientists (beta), the Claude Academy course for life scientists, runs between 2 and 7 minutes. For example, lesson 36, "Learn what a benchmark is", is listed at 3 minutes. It isn't mostly reading: the majority of lessons are hands-on exercises that you carry out in Claude. Lesson 36 combines the two, with a short reading followed by a prompt that you try in your course chat with Claude.